Finding the arguments on each side of an unsettled question is one kind of task that Westlaw Deep Research in Claude is meant for. Others include tracing how a statute, regulation or doctrine is being interpreted and applied, identifying a jurisdiction's governing standard, setting out a claim's elements or defenses, and learning how courts have ruled or which authority supports or challenges a position. All of these appear as recommended uses of the CoCounsel Legal plugin.